The GitHub sync of a Claude project, refreshed with the "Sync" icon, keeps the project's repository content at the most up-to-date version of the codebase. It should be refreshed periodically. Two moments matter especially: before starting a new analysis, and when you know that the repository has had significant changes.